A freelancer who uses the Claude Code CLI every day writes her first agent script. She never pointed it at a configuration file, yet it picks up settings that she saved for the CLI.

This is the default behavior of the TypeScript Agent SDK. The `settingSources` option selects which settings files load from disk, and her call leaves it out:

```typescript
import { query } from "@anthropic-ai/claude-agent-sdk";

const result = query({ prompt: "Analyze this code" });
```

When `settingSources` is omitted or `undefined`, `query()` loads the same filesystem settings as the Claude Code CLI: user (`~/.claude/settings.json`), project (`.claude/settings.json`) and local (`.claude/settings.local.json`). If she likes that, she changes nothing. If she wants fewer files, she sets `settingSources` explicitly. The option does not govern everything, because some inputs are read regardless of its value.